At least 30 days of advance notice is what Anthropic said Enterprise admins will get before their organization sees any change from the merger of two ways of working with Claude. The merger in question makes Claude Cowork and chat one Claude, so that users can ask a quick question or hand over a bigger task without choosing a mode first. Anthropic stated the 30-day minimum in its Claude changelog.